"Approval is now: None," read the message that a Python bot posted to the team chat at a restaurant menu-planning company. The bot had tried to copy the new state straight out of an incoming notification from Anthropic.

That notification is the `user_profile.program_status_updated` webhook event, which Claude Platform sends to platforms that offer Enterprise Frontier Safeguards (EFS) to their customers. It has no status inside it. What it supplies is the customer's identity, in `data.user_profile_id`, so the bot needs a second step:

```python
profile_id = event["data"]["user_profile_id"]
path = f"/v1/user_profiles/{profile_id}"  # send a GET request to this path
```

The profile returned by `GET /v1/user_profiles/{id}` has the current EFS status in `programs.efs`, and the chat message should quote that value. Listing user profiles is no shortcut here, since list results return the field as `None` in Python.